An instructional coach supports teachers across science, history and reading, and each of them brings a different request. One needs extra material on a topic, another wants practice for a single skill, and a third is working toward a specific standard with students at different levels. The coach would like one recommendation that covers all three. Diffit, a plugin in the Claude marketplace, fits this range according to its listing, which says users can "Get quality supplemental resources and differentiation support for any topic, skill or standard." Supplemental resources are materials added to the main lessons, and differentiation means adjusting teaching to students' differing needs. Because the listing names topics, skills and standards alike, each teacher can start from their own kind of request. Each one asks Claude for what they need, and the listing says Diffit generates it.